`$client->beta->files->list()` in the Claude PHP SDK lists the files of a Managed Agents session when it is given two named arguments. `scopeID` holds the ID of the session, for example `sesn_abc123`. `betas` is an array that carries the beta identifier `managed-agents-2026-04-01`. The listed files are available in the `data` property of the result.

```php
$files = $client->beta->files->list(
    scopeID: 'sesn_abc123',
    betas: ['managed-agents-2026-04-01'],
);
```